**Code patterns at risk when leaving Claude Fable 5.1**

Editing earlier turns and resending thinking blocks fails a test called the prefix check and gets a 400 error. Sending a conversation back to Claude Fable 5.1 hands it newer thinking blocks that it can't read. Declaring the computer use tool `computer_20251124` outside Amazon Bedrock draws a 400 error. In the beta advisor tool, naming any advisor besides Claude Fable 5.2 or Claude Mythos 5.2 is rejected for the upgraded executor model. These four cases are the breaking changes in a Messages API migration from `claude-fable-5-1` to Claude Fable 5.2 (`claude-fable-5-2`).